The Early Reachability Audit in Anthropic's Claude Security plugin gives Claude six patterns to check while tracing from entry points. They are dispatch tables that register handlers for all states and leave state checking to each handler; cryptographic parsing of attacker-supplied certificate chains, tickets or signatures before any identity is established; resumption and fast-path machinery running application-adjacent code before full authentication completes; unauthenticated control or diagnostic messages multiplexed into an otherwise authenticated channel; error paths that format, reflect or log attacker input pre-authentication; and session objects allocated and mutated for unauthenticated peers.